Whether a finished result is on hand decides how an application forwards the user's next message once Claude has ended its turn. With nothing finished, the text is sent normally and the slow call keeps running. With a result in hand, one `user` message carries the result first and the text after it, on every model except Claude Haiku 5.5, which gets the result in a separate request. These rules belong to async tools on the Claude Messages API, in which a slow tool call is answered with `status: "running"` and completed later.